Logging both the words of a reply and the tokens spent on it requires one Claude API call in the Anthropic TypeScript SDK. The reply is an array of blocks rather than a single string, so loop over it and keep the blocks whose `type` equals `"text"`. That array is `message.content`. Exact input and output token counts for the request sit beside it in `message.usage`.

```typescript
const client = new Anthropic();

const message = await client.messages.create({
  model: "claude-opus-5-6",
  max_tokens: 1024,
  messages: [{ role: "user", content: "Suggest a name for a bakery." }]
});

for (const block of message.content) {
  if (block.type === "text") {
    console.log(block.text);
  }
}
console.log(message.usage.input_tokens, message.usage.output_tokens);
```